Lower inventory carrying costs and higher on-site conversion rates are two results that Anthropic attributes to AI in retail. Better demand forecasting produces the cost reduction, and personalized experiences produce the gain in conversion. Anthropic offers the pair as illustrations of its claim that AI is already transforming retail operations, a claim made in the foreword of "The enterprise AI transformation guide for retail."